**I keep my tool results small, so my Claude agent pages through long lists bit by bit. That's best for speed, right?**

For tasks that page through long results, bigger pages can be faster. If each lookup returns more, for example double the rows, the agent needs fewer lookups to reach the end, and each avoided call to the Claude API is one less wait for the first token. In the Claude Cookbook's latency eval (November 2026), doubling the estimate lines or ledger rows per lookup cut median (p50) latency by 10% on Opus 5.5 at medium effort, with no significant change in p90 latency or accuracy. The tradeoff is more input tokens, and the recommendation applies to tasks that actually page through long results.